**Q: We log the `usage` object from every Claude API response. How do I turn that into a cost baseline?**

Roll the logged `usage` objects up per task, not per request, so that all the calls an agent makes for one job count toward that job. Then price four token counts, each at its own rate: regular input, cache writes, cache reads, and output. Cache writes cost 1.25x the input rate for the 5-minute duration and 2x for the 1-hour duration, while cache reads cost a fraction of base input that differs by model. Take the current values from the pricing page. Because the data already sits in your logs, this baseline costs nothing to compute.